**Is there a `status` value that lets one tool call deliver `tool_reference` blocks across several results?**

No. In the Messages API, a call that returns `tool_reference` blocks accepts one result only. An async call spreads its output over a running result (a `tool_result` with `status: "running"`) and late results (results that follow an earlier result of the same call), and neither kind may hold a `tool_reference` block in `content`. Making the block the result's sole content doesn't get around the rule.

Such a request fails with a 400 `invalid_request_error` that includes ``a `tool_result` that holds a `tool_reference` block``. Before editing, find out which result has the blocks, because the repair differs for the call's first result, a progress update, and the late result that ends the call.